`qa_ibes_consensus` is the LSEG tool that the `/research-equity` command calls to gather analyst consensus estimates. The command, part of the partner-built LSEG Financial Analytics Plugin in Anthropic's financial-services repository, passes the ticker and asks for FY1 and FY2 estimates. Four measures are requested: EPS (earnings per share), Revenue, EBITDA and DPS (dividends per share). The period type is "A", meaning annual. From the result, the command extracts the median/mean estimate, the analyst count, the high/low range and the dispersion.